Undoing an automatic spend-limit raise ends in one of two ways: the member's earlier per-user amount comes back, or the limit is dropped and an inherited limit takes over again. The first outcome is the `amount` variant, whose nested `amount` string is a non-negative integer in the minor unit of the limit's `currency`; the second is the `inherited` variant. The Anthropic Terraform provider reports which applies in `reverts_to`, under `items.auto_raise` of `anthropic_effective_spend_limits`.

```hcl
data "anthropic_effective_spend_limits" "report" {}

output "earlier_amounts" {
  value = [for r in data.anthropic_effective_spend_limits.report.items : try(r.auto_raise.reverts_to.amount.amount, null)]
}
```